**Q: Mobile dev here. After the user heads off to sign in with Claude, I want the app to ask our server every few seconds whether login finished. Any objection?**

A serious one: that design could let someone else sign in as your user. For signing in with Claude, a Beta Service, the rule is that a desktop, mobile, or CLI app waiting for the sign-in's result must not obtain that result from your back end.

Polling is the obvious example, and it's exactly what you've described, but the rule is about where the result comes from. Swapping the repeated check for some other way of fetching the result from your back end still breaks the rule. Rework this part of the flow before you ship it.